# Field guide: telling a Safety Case from a Safety Notice

Two kinds of object come out of a poll of the Safety Cases API, a beta part of Anthropic's Compliance API. The `type` field identifies each one.

## `compliance_review_case`

A Safety Case is what your team investigates and responds to. Its fields are:

- `id`, such as `rvc_01Hq3Zt8KpWv5NcR2yLbXs7D`, and `organization_id`
- `status`, such as `{"type": "open"}`
- `created_at` and `updated_at`
- `workspace_id`
- `policy_categories`, such as `["cyber"]`
- `enforcement_action`, which can be `null`
- `transcripts`, the flagged messages, each with `item_id` and `user_profile_id`

`GET /v1/compliance/review/cases/{case_id}` returns a single one.

Two fields need care. The API sets `transcripts[].user_profile_id` to `null` when there's none, and also when the message is more than 28 days old. A closed Safety Case from the API always has a `status.reason`. Safety Case files, which Anthropic can write to a bucket in your cloud account, differ on both points: the `user_profile_id` key is left out if there's none, and `status.reason` can be `null`.

## `compliance_review_notice`

A Safety Notice is Anthropic's message about one or more of your Safety Cases or about your organization as a whole. It holds `id` (such as `rvn_01Jt5Yw2MnQx8VbK4zRcHd6F`), `organization_id`, `case_ids`, `kind`, `created_at`, `message`, and `respond_by`. A notice can ask for an answer by a set time, and `respond_by` is `null` when it has no deadline.

`kind.type` describes the notice. With `response_requested`, you answer by responding to the Safety Case. With `question`, you answer through your Anthropic account team. A `warning` is a warning. Other kinds can appear later.

The file version of a Safety Notice drops `type` and `organization_id` and gains `schema_version`.